Two agent ideas are on the whiteboard at an animation studio. One turns meeting notes into a slide deck. The other inspects scene files with an in-house command-line program and a large asset library on the studio's servers. The developer is deciding where each one's tools should run.

Claude Managed Agents has two environment types. With `cloud`, Anthropic provisions a sandboxed container per session, and that suits simple jobs like the slide deck. With `self_hosted`, tools execute on the developer's own worker.

Three signals point to `self_hosted`: tools must run on the developer's infrastructure, secrets can't leave it, or the job needs binaries or data that the cloud container won't have. The scene inspector matches the third. On Claude Platform on AWS, the worker authenticates with IAM instead of an environment key, and those sessions can't attach memory stores.